# Questions and answers on extending the Chat SDK × Claude Managed Agents quickstart

These answers concern `managed-agents/chat-sdk` in anthropics/claude-quickstarts, a research analyst served through the web adapter of Vercel's Chat SDK.

**Why does a `curl` replay of a request come back with an empty assistant turn?**
The Chat SDK's state adapter is used to dedupe message IDs that were already processed. Mint a new message `id` for every request. The browser client `useChat` always does so.

**Does that dedup survive a move to several server instances?**
It holds across instances only after `createMemoryState()` is swapped for `createRedisState()` with `REDIS_URL` set. Multiple instances also need sticky sessions keyed on the conversation ID. The reason is that `src/managed-agents.ts` serializes turns within a single process, and two instances streaming one session would both post every reply.

**How is the system prompt, model or name changed?**
Edit `setup/agent-config.ts` and run `npm run update-agent`, which uses `agents.update` to publish the changes as a new version of the existing agent. New chats pick up the latest version; sessions already running keep the version they are pinned to. Never use `npm run setup` for this purpose, because it would make a duplicate agent.

**Can the analyst send a scheduled brief on its own?**
Not on web v1. The web adapter can write only during a request that it is answering, so proactive sends have no path there. Slack, Telegram and WhatsApp adapters are push-capable and suit anything the bot initiates.